A veteran special education teacher expects pushback when she leads her school's AI session. One colleague has already told her, "Those choices get made above our heads, so why should we spend an afternoon on it?" She wants an honest answer ready.

The AI Fluency for pK-12 Train the Trainer course on Claude Academy gives her one, because it is the reasoning behind the whole kit: educator voice belongs at the center of AI decisions. AI is reshaping education right now, and decisions made today will shape classrooms for years. Educators have to be in the room when those decisions are made, since they are closest to the impact, and no algorithm can replicate the relational, human work at the heart of teaching. She can find this case in the course's introductory lesson and put it to her colleagues in her own words.